Two months of work by a three-person team was once needed for some internal tool projects that business users now finish in 1-2 hours. Anthropic's customer story attributes this comparison to reports from organizations building their tools with Spring.new, a platform that uses Claude on Google Cloud's Vertex AI to create custom applications from natural language prompts.